A university's IT administrator gave a research lab its own workspace on the Claude API and now wants that lab held to a custom ceiling during thesis season, then released from it in the summer. One beta organization endpoint in the Claude API covers both moves. Set Workspace Rate Limits sets or clears rate-limit overrides for one rate-limit group in a workspace:

```
POST /v1/organizations/workspaces/{workspace_id}/rate_limits/{rate_limit_id}
```

The path holds two identifiers, `workspace_id` and `rate_limit_id`. The administrator sends this POST to put the override in place, and uses the same endpoint months later to clear it. Each call acts on one rate-limit group within the workspace. To see the workspace's limits, he can use the companion beta endpoint, `GET /v1/organizations/workspaces/{workspace_id}/rate_limits`.